Two 720p subscriptions and two share subscriptions are maximums in the Zoom Video SDK, reported as reason 2 (HasSubscribeTwo720P) and reason 4 (HasSubscribeTwoShare). An existing HD subscription gives reason 1 (HasSubscribe1080POr720P), too many subscriptions give reason 3 (HasSubscribeExceededLimit), and a combined limit gives reason 5 (HasSubscribeVideo1080POr720PAndOneShare). Reason 6 is TooFrequentCall and reason 0 is None. According to the Windows troubleshooting guide in the Zoom plugin for Claude, these are the codes to read when the `onVideoCanvasSubscribeFail` callback fires.